**`content` as an array of blocks in a vision request**

`content` in a Claude Messages API request can be a string or an array of blocks, and a vision request uses the array form for its `user` message. Anthropic's Python and `ant` CLI examples put the `image` block first and a `text` block with the question after it:

```python
{
    "role": "user",
    "content": [
        {
            "type": "image",
            "source": {
                "type": "url",
                "url": "https://platform.claude.com/docs/images/vision-example.jpg",
            },
        },
        {"type": "text", "text": "What is in the above image?"},
    ],
}
```